**Renaming or recoloring a Workspace in the Claude Console**

If a Claude Console Workspace needs a different name or a different identifying color, both can be changed after creation, except on the default Workspace. Find the Workspace in the Workspaces list and click the ellipsis beside it. The menu item to select is "Edit details". Make the change to the name, the color, or both, then click "Save" to apply it.